**How do I finish a plugin's skill registration after `registration_pending`, and does the fix have side effects?**

Upload the same files once more through the Plugins API. That reruns the registration of the skills with claude.ai, which the server did not finish the first time. Do it even when the response carried `x-should-retry: false`, and even when the first version's content scan is still `processing`. If the new upload succeeds, continue with the version in its response.

There are side effects. The plugin gains one more identical version, and that version is normally served at once. Members can then lose the plugin through content scanning. If the original error came from Create a plugin, send the files as a version rather than repeating the create.